**Is Claude basically a giant database of scraped text?**

*My understanding is that Claude keeps copies of everything it was trained on and stitches pieces together when I ask it something. Right?*

That picture is mistaken, according to Anthropic. Large language models such as Claude are trained on text, images and multimedia so that they learn the patterns and connections between words and content. They do not store text the way a database does, and they do not simply "mash up" or "collage" existing material. What a model takes from training is general patterns, which it uses to help people create new content. Once training is finished, the model has no access to the original training data and does not pull from it when it answers you.